**Q: We just got a demand letter. If I run it through the claude-for-legal litigation plugin, does it only summarize the letter, or does it tell me what I can do about it?**

It lays out choices and picks one. The `/demand-received` skill, part of the litigation-legal plugin in Anthropic's claude-for-legal repository, tells Claude to present 3-4 response options for an inbound demand letter, each with its tradeoffs. The skill defines four: A is a substantive response, B is a holding letter, C is a settlement response, and D is ignore + preserve. Claude is then told to recommend one and be specific about why. That recommendation is flagged in the triage document for counsel to confirm before executing, and the skill does not send any response itself.